**How does Jeff Rubin at Syracuse University judge whether the Claude rollout is working?**

Jeff Rubin, Syracuse University's Senior Vice President and Chief Digital Officer, named three concrete signs in Anthropic's case study on the university: "When a professor redesigns an exam and scores jump 12 points, when a budget officer finishes in minutes what used to take hours, when a dean pulls a donor report that used to take two weeks; that's when you know it's working." The first example matches Rubin's own course. He replaced a multiple-choice practice exam with one in which students receive a term, type an answer and have Claude grade it, and exam scores rose 12 points.